**Annotated request: one service account key across several Claude Platform workspaces**

An unattended translation service runs on a server with no identity provider and does work for two workspaces. Claude Platform has authentication methods that need no key, and those deserve a look first, but a server without an identity provider is a case that keys suit. The service calls Claude and doesn't manage the organization, so it needs a Developer API key, not an Admin API key.

Deepak, an organization admin, creates a service account key scoped to the organization. Nobody but an organization admin could have created that type. Deepak's role would also allow a personal key scoped to the organization, which organization developers can create too. His Workspace Admin role in every workspace would allow workspace-scoped personal keys and legacy workspace keys.

A request from the service has this shape:

```http
POST /v1/messages
Authorization: Bearer YOUR_API_KEY
anthropic-version: 2026-10-21
anthropic-workspace-id: YOUR_WORKSPACE_ID
content-type: application/json
```

- `Authorization` carries the key after `Bearer`. The legacy `x-api-key` header is an alternative, and a request sends only one of the two.
- `anthropic-workspace-id` names the workspace. An organization-scoped key works in the workspaces where its owner's role allows API use, here the service account's role, so every Claude API request must say which one it targets.

Had Deepak scoped the key to a single workspace, the service could omit that header, but the key would work only in that workspace. It would also stop working if the service account lost access to the workspace or if the workspace were archived.